**In Claude Desktop on Bedrock Mantle, what stops Claude from doing something dangerous in Auto mode, and does anything about my machine get sent out for it?**

A safety check does. In Auto mode, Claude's actions are reviewed, and the ones that the check judges risky are blocked. In Claude Desktop on 3P with Amazon Bedrock Mantle (Amazon Bedrock's Anthropic-native API surface), sessions ask your model provider to perform that review.

Some information about the session does go out. Each request that asks for the review describes the session to the provider, including details such as folder paths and a user name. Claude Code, which runs Claude Desktop's sessions, also has a built-in check that reviews actions when the provider doesn't, but that check ends on February 16, 2027.